After three weeks of AI-assisted coding, a solo developer making fleet-scheduling software notices that Monday's code follows different patterns from Friday's. She wants a routine that keeps her sessions consistent.

Anthropic's Founder's Playbook recommends starting each Claude Code session by revisiting the scope document and providing the CLAUDE.md architectural context document, a markdown file of project-level instructions for Claude Code. It suggests a simple session template with three items: the architectural context document, the specific task for the session, and any constraints or patterns to observe. At the end of each session, she adds a brief log entry to the context document covering what was built, what decisions were made, and what assumptions the session introduced. The guide calls five minutes of documentation per session cheap insurance against architectural drift that compounds into an unmanageable codebase.